# Comparison: token limit or schema failure in Claude structured outputs?

Short or broken JSON from a Claude structured outputs request has more than one possible cause, and the remedies differ. Two stop reasons are easy to confuse.

`max_tokens` means that the response was cut off by the token limit. The remedy is a retry with a higher `max_tokens` value.

`schema_enforcement_failed`, available on models later than Claude 5.5, can mark the rare response that doesn't match the JSON schema. Its `content` can be empty, its JSON can be truncated or absent, and the response is billed. The remedy starts with discarding the response and sending the request again from your own code.

Looking at the output won't reliably separate these cases, because both can leave empty or incomplete JSON. The `stop_reason` field does separate them, but two ways of calling Claude hide it.

**OpenAI SDK compatibility.** A `schema_enforcement_failed` stop shows up as a `finish_reason` of `length`. That is the same value reported at the token limit, so `length` alone doesn't establish that the limit was too low.

**SDK parsing helpers.** When the JSON is cut short at `schema_enforcement_failed`, `client.messages.parse()` raises `pydantic.ValidationError` in Python and `AnthropicError` in TypeScript. Stream helpers with an output format raise the same errors. None of these errors names the stop reason. An application can catch the error, or it can call `client.messages.create()` and read `stop_reason` before parsing. The second option suits code that must pick a remedy by cause.